**I just opened my first issue on the Model Context Protocol repo and really enjoyed it. Is there any defined way to become more involved, or does it come down to knowing the right people?**

There is a defined path. SEP-2148, "MCP Contributor Ladder", created on 2026-01-15, established a formal ladder for the Model Context Protocol (MCP) project. It spells out roles, the responsibilities of each role and the criteria for advancing, starting at first-time contributor and running through Core Maintainer. Its purpose is to give community members a transparent view of how to grow their involvement and influence.

SEP-2148 has Final status and records the design as accepted, so later changes are not reflected in it.